A truncated Claude Messages API response may show no trace of the tool call that was being written when tokens ran out. That omission is possible with strict tools. The Python check `response.content[-1].type == "tool_use"`, which suits requests without strict tools, can therefore miss the problem. For a strict-tool request, treat every `stop_reason` of `"max_tokens"` as the trigger and resend with a larger `max_tokens`, whatever the last block is. If the Resumable Messages beta is enabled, its own procedure replaces this one.